When product behavior in Claude for Government needs a default that spans an entire tenant, a tenant administrator sets it at the tenant level. The tool for this is the tenant-level Config page, reached by going to **Settings > Config** in the tenant view of the admin portal. Its list of settings matches the list that appears on an organization's own Config page, so the settings available as tenant-wide defaults are the same ones found at the organization level.